Snapping a receipt and getting the total read back is the next feature for an expense tracker on iPhone. The developer has set aside a day to write a converter that repackages each photo the way the Claude API expects.

That day can go elsewhere. The app reaches Claude through Claude for Foundation Models, the beta Swift package for Apple's Foundation Models framework on iOS 27 and the other OS 27 betas. Image content goes in through the framework's standard session API, on the same `LanguageModelSession` used for text, and the package converts it to the Claude API's image format.

The condition is the model. Each `ClaudeModel` declares what it accepts, and image input is one of those capabilities. A model whose capabilities include image input declares the framework's vision capability, so the tracker needs such a model. The photos must also meet the Claude API's image requirements for vision.